One `gcloud` login has always seemed enough to a developer at a brewery-inventory app, who just made a fresh Google Cloud project to hold Claude's safety data and is about to start Terraform.

The setup for customer-owned storage, the Enterprise Frontier Safeguards (beta) feature that keeps Sealed Safety Data in your own bucket, calls for two logins and three enabled services first. Run these in the folder holding `customer-bucket-setup-gcs.tf`, the Terraform file downloaded from the Claude Console:

```bash
gcloud auth login
gcloud auth application-default login
gcloud services enable storage.googleapis.com --project acme-claude-storage
gcloud services enable cloudkms.googleapis.com --project acme-claude-storage
gcloud services enable iam.googleapis.com --project acme-claude-storage
```

Replace `acme-claude-storage` with your project ID. The file creates a bucket, a Cloud KMS key, custom roles and grants. With both logins done and all three services enabled, continue to `terraform init` and `terraform apply`.